**When I use Move to project on a Claude Code cloud session, does the thread get everything, including Claude's in-progress edits?**

Not everything. The new thread starts from a copy containing the session's messages and the files you attached. Work that Claude hasn't pushed to the repository is not included.

The original cloud session goes to your archived sessions, where you can delete or unarchive it. Archived originals are deleted automatically, 14 days after the move at the earliest, with some exceptions, so unarchive the session within 14 days if you want to keep it. **Move to project** is available on Pro, Max, Ultra, and Team plans if you have Projects (public beta), but not on Enterprise plans.